**Three rules for side-channel metrics**

Side-channel metrics are figures such as time per turn, cost per call and output tokens in an eval of a Claude-powered app. They are recorded on every case, whichever grader judges quality. They occupy separate columns beside the quality score and are not folded into it. They are reported as absolute numbers first, as in "19.8 s/turn, $0.031/call, 480 output tokens".